About a million and a half people, 1.5 million by the count in an Anthropic customer case study, were turning ideas into working software on a single platform without writing code. They did so through an AI agent that runs on Claude and the Claude Agent SDK, Anthropic's toolkit for building agents on top of Claude Code. The platform belongs to Anything, a North American software startup, and the case study carries the title "Anything builds coding agent for 1.5 million users with Claude Agent SDK."